# Code review: a personal Claude Code settings file

A developer who works mostly in the chat panel of the Claude Code VS Code extension submitted this `~/.claude/settings.json`. The stated aims were to stop file snapshots and to stop conversations from being summarized during long breaks.

```json
{
  "fileCheckpointingEnabled": false,
  "idleCompaction": false
}
```

**First key: change requested.** Checkpointing snapshots the files Claude edits so `/rewind` can restore them. For the VS Code chat panel and the desktop app's Code tab, the way to stop it is `CLAUDE_CODE_DISABLE_FILE_CHECKPOINTING`, not this key. Put the variable in the `env` block of user settings on the machine that runs the session. It stops terminal snapshots as well.

**Second key: approved, with notes.** Idle compaction shrinks a long conversation that you have left alone, so that the next message carries a summary in place of the full history. The Boolean `idleCompaction` defaults to `true` and is valid in any settings file. Be aware that `false` has two effects: it ends idle compaction, and it also ends the automatic summary on resume, the one announced by `Resumed from a summary to save usage`.

Check the installed version too. Releases before v2.1.290 ignore `idleCompaction`, and there the way to stop idle compaction is to turn off `autoCompactEnabled`.

For a single session, `DISABLE_AUTO_COMPACT` is another option, but it reaches further: the variable disables auto-compaction together with idle compaction.

**Revised file:**

```json
{
  "idleCompaction": false,
  "env": {
    "CLAUDE_CODE_DISABLE_FILE_CHECKPOINTING": "1"
  }
}
```